Client-side fallback shares a single model list across four platforms: the Claude API, Claude Models on Google Cloud (Anthropic managed), Claude Models on Google Cloud (Google managed), and Microsoft Foundry (hosted on Anthropic). On each, this SDK middleware for retrying refused requests is in beta on the Messages API for twelve models: Claude Fable 5.2, Mythos 5.2, Fable 5.1, Mythos 5.1, Fable 5, Mythos 5, Opus 5.6, Opus 5.5, Opus 5, Sonnet 5.6, Sonnet 5.5, and Haiku 5.5.